**Q: I'd rather dig into Claude Code's memory use myself before filing anything. How do I read the heap snapshot?**

Start with the summary that `/heapdump` prints, because it tells you whether the snapshot will be useful. If it says most memory is JS heap, open the `.heapsnapshot` file in Chrome DevTools under Memory → Load, then sort by retained size to see what's holding the memory.

If the summary says most memory is native, DevTools won't help, since the snapshot can't show native memory. In that case, include the summary's leak indicators, such as a high memory growth rate, in your report instead. Either way, don't share the `.heapsnapshot` file or attach it to a public issue; it includes names from your data.